Morning runs of a fish market's pricing agent should read yesterday's notes first, while evening runs should record the closing prices. The developer keeps rewriting the notebook's general description before each run to say which job applies.

That description is the `description` of a memory store, the public beta feature of Claude Managed Agents for text documents that persist across sessions. Guidance for a single session has its own place: the optional `instructions` field on the `memory_store` resource, set at session creation. It adds to the store's `name` and `description` and can run to 4,096 characters. The morning entry in `resources[]`, in Python:

```python
{
    "type": "memory_store",
    "memory_store_id": store.id,
    "instructions": "Check these notes before starting any pricing task.",
}
```

The evening session passes different `instructions` for the same store.